Label deference concerns the names attached to responses that an LLM judge (a model serving as grader) sees in an eval of a Claude API application. The risk is that the judge defers to the label instead of assessing the content. The safeguard is to withhold that information: the judge is never told which response is the "reference", the "baseline" or the "human" one.